# Timeline of a Run When the Trello Connector Is Unavailable

This sequence illustrates the calendar rules of the social-content-engine skill in Anthropic's Small Business plugin. In the scenario, the owner views the calendar on a Trello board, HubSpot is connected, and the Trello connector is not available today.

**Start of the run.** Claude opens the existing calendar, `content-calendar.md`, before anything else. Its `Home:` line, which records where the owner views the calendar, names the Trello board.

**Sorting out the records.** Since HubSpot is connected, its staged queue counts as the system of record for anything already scheduled. Items still in draft belong to the calendar.

**Status report.** Three things are shown ahead of any new proposal: the posts published since the last run, the posts still scheduled, and the date on which the gap with nothing drafted starts. The last item carries weight because, as the skill puts it, "Owners judge this skill on whether the gap is shrinking."

**Conflict check.** Before the new plan is presented, Claude flags any of these: a pair of same-day posts for the same product, a promotional post landing on a holiday, or a sale post that runs after the sale ends.

**Delivery.** With Trello out of reach, the skill has Claude keep the file current and deliver the artifact view, the default way of showing the calendar. Claude says that the Trello home was skipped and explains why. It does not clear the `Home:` line. The same fallback applies when the line names Notion and the Notion connector is the one missing.